# Comparing the Three Skills in the AWS Serverless Plugin

The AWS Serverless plugin for Claude includes three specialized skills: the core AWS Lambda skill, the AWS Serverless Deployment skill and the AWS Lambda Durable Functions skill. Its marketplace listing gives each a separate scope.

| Skill | Main concern | What it covers |
|---|---|---|
| AWS Lambda (core) | Full-lifecycle serverless development | Project initialization, event source configuration, performance tuning, cold-start mitigation, observability |
| AWS Serverless Deployment | Infrastructure, testing and deployment | Infrastructure-as-code generation, SAM template validation, container-based local testing, production deployment workflows |
| AWS Lambda Durable Functions | Resilient, long-running multi-step applications | Automatic state persistence, saga patterns, human-in-the-loop callbacks |

The AWS Lambda skill is the one that the listing calls core. It follows development from the first step of initializing a project to later work on speed and monitoring. Four event sources, the services that trigger a function, are named for it: DynamoDB, SQS, Kinesis and Kafka. For observability it works with CloudWatch and X-Ray.

Where the core skill centers on development, the AWS Serverless Deployment skill handles the route to production. It generates infrastructure as code, validates SAM templates, tests locally in containers and handles the workflows for deploying to production.

The AWS Lambda Durable Functions skill is defined by a type of application. It enables building applications that have multiple steps, run for a long time and are resilient. State is persisted automatically in such applications, and the skill also covers saga patterns and callbacks that put a human in the loop.